The Claude for Government web portal offers three views, and links in the footer move between them. The admin view is where owners manage their organization. The account view shows your own account, usage, and sessions; the portal's links label it the user view, so you reach it with Switch to user view and return with Switch to admin view. The tenant view opens from Switch to tenant view, a link that tenant administrators get in addition to the others.